`plugin_errors` is a field of the Claude Agent SDK's init message, the system message with subtype `init`. When a plugin passed through the `plugins` option is missing from the init message's `plugins` list, this field gives the reason. Read it first, then work through the manual checks: the path points to the plugin root, any `plugin.json` manifest is valid JSON, the directory is readable, and the directory exists.